Tenants message a property-management assistant about repairs, and the app wants to slip in a notice that the plumber's visit has moved. Its first design puts the notice just ahead of the tenant's newest message.

That order breaks the placement rules for a mid-conversation system message, the Claude API's `{"role": "system", ...}` entry in `messages`, available on models that support it. There is a rule for each side. The entry before it must be a user message, or an `assistant` message ending in server-tool use. After it comes either nothing, because it ends the list, or an `assistant` turn. A user message therefore cannot directly follow it.

Swapping the two entries satisfies both rules:

```python
messages = history + [  # earlier turns
    {"role": "user", "content": "When is someone coming about the leak?"},
    {"role": "system", "content": "The plumber's visit moved to Thursday morning."},
]
```